Chiara Chatterjee maintains a codebase spread over several programming languages, and her reviewers hold hand-written code to a strict set of rules. She wants to know whether code that Claude writes would be judged by a looser standard. SonarSource addresses this in the listing for its SonarQube plugin in the Claude plugin marketplace. The company says the plugin applies the same quality standards that already govern developer-written code to every line of code Claude produces. Those standards, as SonarSource counts them, include 7,500+ rules, secrets scanning, agentic analysis and quality gates, across 40+ languages. For Chiara, the claim means one bar for both kinds of author: what her developers type and what Claude generates are measured against the same SonarQube rules and gates.